**Q: The API disabled our OpenTelemetry destination. How do I turn it back on with Terraform?**

A: A normal apply won't do it. On the `anthropic_beta_telemetry_destination` resource in the Anthropic Terraform provider, `state` is a read-only attribute that says whether the destination receives deliveries, and Terraform does not change it. To enable a destination again after the API disables it, use the Console or the API.

`terraform apply -replace` also gives you an enabled destination, but it carries a risk. The replacement deletes the old destination first, so export stops if the API refuses the new one.